On the second day of a new month, Lars checks his shipping company's Claude Code numbers in the Claude Console, where he has the Admin role. Last week the total of accepted code lines was large, and today it is tiny. He worries that the team has abandoned the tool or that something broke.

The drop is expected. Usage metrics in Claude Code analytics display data for the current calendar month, and they reset at the beginning of each month. Lars is looking at a count that started over a day ago. To judge whether activity really changed, he should use the historical data visualization, which has daily granularity for tracking trends over time. A lasting decline would show up there from one day to the next, apart from the monthly reset.